To limit the places from which a leaked Claude API key can be used, an organization can restrict the network addresses that it accepts. The Claude Console feature for this is IP allowlisting, which is in beta. Each organization can add as many as 1,000 entries, written as individual addresses or CIDR ranges, in IPv4 or IPv6. A request from an unlisted address is refused when it targets a service that the allowlist covers.